A data scientist named Aiko hears teammates talking about plugins that simply showed up in their Claude Code. Hers never did, and nothing asked her for a password. Her company distributes the plugins from a repository on GitHub Enterprise Server (GHES), its self-hosted GitHub instance.

The administrators registered that plugin marketplace through `extraKnownMarketplaces` in managed settings. With that setup, Claude Code clones the repository using whatever git credentials each machine already has. On a machine that lacks credentials, the clone fails without prompting for them, which explains the silence.

To see the reason, Aiko runs `/plugin` in Claude Code and opens the **Errors** tab, which shows why the clone failed. What she needs is git access to the GHES host from her own machine. GHES support is offered on Team and Enterprise plans.